**Q: "Programmatic tool calling." What is it, and is it still behind a beta header?**

Programmatic tool calling is a Claude API feature that allows Claude to call tools from within code execution, the sandboxed environment where code runs. Its purpose is to reduce latency and token usage in multi-tool workflows, such as an agent that checks inventory, looks up shipping rates, and pulls order history for a single answer. On the header question: no. The feature launched in beta on November 24, 2025, and from February 17, 2026 it was available with no beta header required. The code execution tool that it builds on stopped requiring a beta header on that same February date, so a new integration needs no header for either one.